Each time Lukas approves a plan in Claude Code, new output arrives sooner than he'd like. He is a data analyst who works by ear, in screen reader mode (flat text without decorative borders or animations), and he wants a longer pause at that moment.

`CLAUDE_AX_ANNOUNCEMENT_HOLD_MS` controls it. In screen reader mode, this environment variable sets how many milliseconds the screen stops updating after a plan is approved. The default is `1000`, and Claude Code caps the hold at `10000`. Lukas picks three seconds in Windows PowerShell:

```powershell
$env:CLAUDE_AX_ANNOUNCEMENT_HOLD_MS = "3000"
claude
```

He sets it in the shell because Claude Code ignores this variable in project and local settings. It requires Claude Code v2.1.288 or later, so an older install has to be updated first.